# Reading bucket statuses for Enterprise Frontier Safeguards storage

Enterprise Frontier Safeguards (EFS) is a beta offering. It is available under your agreement with Anthropic, such as the Internal use only terms, the Commercial Terms of Service, and the Service Specific Terms. A workspace can pair EFS with customer-owned storage, meaning a bucket of yours in Amazon S3 or Google Cloud Storage. The Claude Console lists each such bucket as a storage destination.

To see where a bucket stands, open the Data retention page in the Claude Console (https://platform.claude.com/data-controls/retention), make sure **Organization** is selected at the top, and look under **Storage destinations**. Each bucket carries one of six statuses.

Three of them describe a bucket on its way into use. **Needs setup** appears while **Test setup** has not passed. **Ready** means that the bucket passed **Test setup** and that no workspace uses it. **Active** means that a workspace is set to use it.

One status reports trouble: **Failed last check** tells you that the most recent check of the bucket did not pass.

The remaining two describe a bucket on its way out. **Draining** marks a bucket that a workspace once used and that none uses now. A draining bucket still has to be kept, and Anthropic's access to it has to be kept as well. **Deleting** means that Anthropic is finishing a delete of the storage destination, and you can't use the destination.

**Ready** and **Draining** are easy to confuse because neither has a workspace using it at the moment. The distinguishing point is history: **Draining** records that a workspace used the bucket earlier, and that is the status that comes with the instruction to keep the bucket and Anthropic's access.